**Worked example: from audit to test design with LinkedIn Ads Optimizer – Automations.app**

Suppose a B2B (business-to-business) marketing team wants to find out what to improve in its LinkedIn advertising. Four skills in LinkedIn Ads Optimizer – Automations.app, a Claude marketplace plugin made by Automations.app, match the stages of that work. The order below is one possible sequence.

1. **Take a broad look.** The team begins with `linkedin-ads-audit`, which audits LinkedIn Advertising in Campaign Manager. Its subjects are B2B campaigns, lead generation, targeting, creative, conversion measurement and qualified pipeline.

2. **Examine the ads themselves.** If creative needs closer attention, `linkedin-ads-creative` audits LinkedIn B2B ad creative, formats, copy, landing pages and offer-message match. It works from approved screenshots or existing assets, so the team supplies material of that kind.

3. **Turn findings into a plan.** With an audit in hand, the team uses `linkedin-ads-action-plan`. This skill translates a LinkedIn Ads audit into a read-only action plan ranked by evidence, and the plan comes with practical tests, owners and expected checks.

4. **Design a test.** For an item that calls for testing, `linkedin-ads-experiments` designs LinkedIn Ads tests. A test can address audience, offer, creative, Lead Gen Forms, bidding or measurement, and the skill designs it with qualified-pipeline guardrails.

The result is an audit, a creative review, a ranked plan and a test design. The plugin makes no account writes, so none of these steps changes the team's account.